The baseline in a measured latency search normally means the current setup of the Claude API workload, but it gets replaced in one case. If the current setup fails the quality bar on the eval, the search's first job becomes finding a configuration (a combination of model, effort and thinking) that clears the bar. From that point forward, the configuration that cleared it serves as the baseline.